Two minutes before a meeting, a chief financial officer wants one quick reading of how well the company's recorded token holdings line up with an outside check. He has no time for row-by-row detail.

The summary cards in the report from the tres-asset-balance-validation skill answer this. The skill belongs to the TRES Finance plugin for Claude Code and compares TRES balances with DeBank. Its cards show the number of wallets checked, the number of assets compared, and counts of matched, minor, major, missing, untracked and position assets, along with the match rate as a percentage.

A match means a delta under 1%, minor means 1–10%, and major means over 10%. Missing assets are in TRES but not found in DeBank, untracked assets are in DeBank but not tracked in TRES, and positions are DeFi position tokens.